Olga Pirog, Global Head of Data and AI Transformation at IG Group, said the firm "achieved full ROI within the first three months." She credited productivity improvements, speed-to-market gains and agency cost reductions. Pirog added that productivity increased by 100% in some use cases, which she called "beyond my wildest expectations." Her remarks appear in Anthropic's guide "Claude for the financial industry."